**Does Claude Code run all its commands in one terminal session?**

*I'm new to this. I pictured Claude typing into a single long-lived shell, the same way I do.*

That picture is wrong. Claude Code's Bash tool is what Claude uses to run shell commands such as builds, tests, and `git` commands, and separate commands don't share a shell process. Only two kinds of state can survive from one command to the next. The first is Claude's working directory, which carries over under certain conditions. The second is the setup from your shell startup file (`~/.zshrc` or `~/.bashrc`), meaning its aliases, functions, and shell options. A variable exported by one command is gone by the following one.